Planning a campaign meant to move pipeline means settling its audience, its message, its channels, its cost, the division of work and the way to tell whether it worked. Events are excluded from this help and are directed to `event-programme` instead. The skill that covers these campaign decisions is `campaign-planning`, part of the Kowalah plugin listed in the Claude marketplace.